**Q: A colleague told me that questions in "Ask Your Org" are free because the project is set up by the company, so they don't eat into my limits. Is that true?**

Your colleague is mistaken. "Ask Your Org" is Claude's enterprise search project on Team and Enterprise plans, and search queries inside it count toward your plan's standard usage limits. It is treated just like other projects and conversations in that respect. The project is provisioned automatically for the organization and Anthropic manages its system prompt, but asking it "What is our vacation policy?" still counts as usage under your plan's limits.